`CLIENT_ASSERTION_FILE` is the environment variable that Anthropic's Claude Platform OAuth (beta) samples use to locate a client assertion. The assertion is a JWT for your app's **Expected audience**, and it serves as the app's client authentication when you unlink a linked-billing customer through `auth.claude.com`. The alternative is to paste the JWT in place of `YOUR_CLIENT_ASSERTION_JWT`. In Python, the file is read like this:

```python
import os
from pathlib import Path

assertion_file = Path(os.environ["CLIENT_ASSERTION_FILE"])
client_assertion = assertion_file.read_text().strip()
```